`guided-benchmark-selection` is a skill in the BlackRock Advisor Center plugin from the Claude marketplace. Its job is to help choose or confirm a benchmark subject, meaning the thing a portfolio is compared against. The plugin's listing says to use it when someone asks what benchmark fits, wants to compare a portfolio to a model or an index, or wants to set a benchmark.